Gabriel's monorepo has a symlinked folder called `scratch`, and he pointed his checkout script at it to hold isolated copies. Claude Code rejected the location. His second try, an absolute path with `..` in the middle, was rejected as well.

Both refusals come from Claude Code's checks on the path that a WorktreeCreate hook returns. That hook creates the worktree and reports its directory. Claude Code turns down an absolute path containing `.` or `..` segments. It also turns down any path that goes through a symlink below the repository root, since a symlink committed to the repository could send the worktree somewhere outside it.

The error message names the component that was rejected, which tells Gabriel what to change. His hook should return a normalized path that doesn't cross a symlink inside the repository.